Two engineers at a ferry booking company disagree over who should resend declined requests. One expects Claude Platform to hand them to another model automatically. The other has started on a loop in the app. Their passenger assistant runs on Claude Haiku 5.5.

For this model, the second engineer is right. Claude Haiku 5.5 (`claude-haiku-5-5`) has no server-side fallback, so a declined request, which returns `stop_reason: "refusal"`, has to be retried by the app's own code. That is one of two cases that call for a hand-written retry. The other is an app that needs custom logic around the retry.

The loop sends the same request to each model in order, for example `claude-haiku-5-5` and then `claude-sonnet-5-5`. It ends at the first response that is not a refusal, or early when the refusal category is `reasoning_extraction`, which needs a different prompt.